`file.size_bytes` and `file.sha256` are the two fields of an eligibility list version that a caller checks after using the Claude API's beta Download Eligibility List endpoint. The caller compares the downloaded copy's length with `file.size_bytes` and its SHA-256 hash with `file.sha256`. If either one differs, the caller should download the file again. The endpoint is available only to platforms that Anthropic has approved for this.

```
GET /v1/user_profiles/eligibility_lists/{eligibility_list_id}/content
```